**A successful run that is flagged as an error**

Lena maintains a CI job that updates translation files with an agent written on the TypeScript Agent SDK. The job fails whenever the final message has `is_error: true`. Lately it fails on runs whose result message is a `success` one, which looks contradictory.

The SDK can produce this combination. A `success` result message can arrive with `is_error: true` when an entry in its `permission_denials` array has the `auto_mode_unchecked` field. That field, which requires Agent SDK v0.3.337 or later, marks a call that auto mode denied without a verdict from its safety check.

Lena can inspect those entries to see which tool calls were denied. If she wants `is_error` to stay false in this case, she sets the environment variable `CLAUDE_CODE_DISABLE_UNCHECKED_ACTIONS_ERROR` to `1`:

```bash
export CLAUDE_CODE_DISABLE_UNCHECKED_ACTIONS_ERROR=1
```